A historian named Tobias wants to paste several long archive transcriptions into one chat and compare them side by side, and he would rather not split them across conversations. He subscribes to Max. What he should look at is the context window, the number of tokens a model can take in during a conversation. When chatting with Claude on a paid plan (Pro, Max, Ultra, Team or Enterprise), seven models offer the largest size of 1M tokens: Claude Fable 5.2, Claude Fable 5.1, Claude Opus 5.5, Claude Opus 5, Claude Sonnet 5.5, Claude Sonnet 5 and Claude Haiku 5.5. Picking any of these for his chat gives Tobias twice the room of the 500K chat models. These figures apply to chat; Claude Code and Claude Cowork list their own sizes, and Claude Haiku 5.5, for example, has 500K tokens in Cowork.